**Questions and answers: a non-lawyer preparing a statement of facts with brief-section-drafter**

These answers describe the brief-section-drafter skill in the litigation-legal plugin of Anthropic's claude-for-legal repository.

*Can the statement of facts argue the case?*
It cannot. The skill says it persuades through selection and sequence: which facts lead, which receive a single line, and which are omitted as neither necessary nor helpful. It normally runs in chronological order. "The contract stated 'X.'" counts as fact, whereas "The contract unambiguously required X" counts as argument.

*Does a fact the other side admitted still need a citation?*
It does. Each fact must point to the record through a page and line reference, a docket entry or an exhibit, and writing "or conceded" does not meet that requirement. For a conceded or stipulated fact, the cite goes to the stipulation document or to the hearing transcript containing the concession.

*What happens if no attorney has reviewed the draft before filing?*
When the configured Role is Non-lawyer and there has been no review, Claude is told to generate a 1-page summary to take to an attorney. It identifies the section drafted, how it ties to the case theory, and the authorities relied on. It lists unresolved `[VERIFY]`, `[UNCERTAIN]` and `[CITE NEEDED]` markers, which flag points still to be confirmed or cited. It also sets out possible problems (factual misstatement, unsupported citation, argument outside the theory) and questions to raise before filing.

*Where does the skill suggest finding a lawyer?*
It names the professional regulator's referral service as the fastest starting point. Its examples are the state bar in the US, the SRA or Bar Standards Board in England & Wales, and the Law Society in Scotland, Northern Ireland, Ireland, Canada or Australia.